**My guess is that education and meeting-related tasks are among the top uses of Claude Cowork. Does Anthropic's data back that up?**

It doesn't. In Anthropic's May 2026 sample of Claude Cowork sessions, education accounted for 2.4% and meeting intelligence for 1.8%. Personal assistance was somewhat larger at 3.8%. All three fell outside the top eight of the study's 20 categories, and every category below those eight made up less than 4% of the data set. For comparison, eighth-placed sales and revenue operations had 4%, while the leader, business process and operations, had 33.4%. These percentages are shares of the sessions Anthropic sampled from May 11 to 31, 2026.